An incident block in the `oncall-handoff` report template (Anthropic's claude-tag-oncall plugin) is headed by the date, a short title, the severity, the start-to-mitigated time with timezone, and links. Four lines follow. "What happened" is one plain-words sentence placed before any metric or monitor name. "Impact" gives a number, unit, window and percentage, plus who noticed first. "Cause and fix" gives the confirmed cause with an evidence link and what changed, saying if the fix is temporary, or reads "undiagnosed, contained by `<action>`". "Watch for" links the metric or query that would show the problem returning.